`get_content` is a read-only tool in the Claude Academy connector, which connects Claude to Anthropic's free learning site. It returns the text of one item. When the item is a course, it returns the course's summary, objectives, and lesson list. There is a limit on two kinds of material: quizzes and members-only lessons don't return their full text.